**What comes with the KoalaFix plugin for Claude?**

The KoalaFix plugin, listed in the Claude marketplace on claude.com, includes two skills, named `koalafix` and `start`. They do different jobs. The `koalafix` skill is the team's shared memory in KoalaFix, which holds facts, decisions, conventions and who is working on what. The `start` skill handles getting going: it connects KoalaFix and shows what it does, in about a minute. Someone who has just added the plugin would meet `start` first, since it is meant for new installs and for questions about setup or sign-in.